**Runbook: removing spiffe-helper from a VM that calls the Claude API (Python SDK)**

This runbook covers a virtual machine whose identity comes from Idira Secure Workload Access (SWA), a SPIFFE implementation. The VM exchanges a JWT-SVID, a short-lived token carrying its SPIFFE ID, for an Anthropic access token through Workload Identity Federation. Today spiffe-helper writes the JWT-SVID to a file. After the change, the JWT-SVID stays in memory, fetched from the SWA Agent by a function called a token provider.

1. **Confirm support.** Providers depend on a third-party SPIFFE library and aren't offered in every language. Python uses `pip install spiffe`.
2. **Recheck the federation rule.** It must now match the application's own SPIFFE ID, which may not equal spiffe-helper's.
3. **Point at the socket.** VMs and bare metal use the path below. Kubernetes uses `unix:///tmp/swa-agent/public/api.sock` instead, with `/tmp/swa-agent/public` mounted by `hostPath` at the same path in the application container. Restrict access to the socket, since any process able to fetch the JWT-SVID can call the Claude API as this workload.

```bash
export SPIFFE_ENDPOINT_SOCKET="unix:///run/swa-agent/api.sock"
```

4. **Keep four variables:** `ANTHROPIC_FEDERATION_RULE_ID`, `ANTHROPIC_ORGANIZATION_ID`, `ANTHROPIC_SERVICE_ACCOUNT_ID`, and `ANTHROPIC_WORKSPACE_ID`. `ANTHROPIC_IDENTITY_TOKEN_FILE` belongs to the file-based setup only.
5. **Replace the client construction.** `JwtSource()` connects to the socket named in `SPIFFE_ENDPOINT_SOCKET`, and `audience` takes a set of strings.

```python
import os
import anthropic
from anthropic import WorkloadIdentityCredentials
from spiffe import JwtSource

jwt_source = JwtSource()


def fetch_jwt_svid() -> str:
    svid = jwt_source.fetch_svid(audience={"https://api.anthropic.com"})
    return svid.token


client = anthropic.Anthropic(
    credentials=WorkloadIdentityCredentials(
        identity_token_provider=fetch_jwt_svid,
        federation_rule_id=os.environ["ANTHROPIC_FEDERATION_RULE_ID"],
        organization_id=os.environ["ANTHROPIC_ORGANIZATION_ID"],
        service_account_id=os.environ["ANTHROPIC_SERVICE_ACCOUNT_ID"],
        workspace_id=os.environ.get("ANTHROPIC_WORKSPACE_ID"),
    ),
)
```

6. **Send a message** from the VM and confirm that Claude replies.